**Q: I'm new to this. What is a "regulatory compliance agent" in Anthropic's agentic coding guide, and which rules does it cover?**

In Anthropic's guide "Scaling agentic coding across your organization" (insights as of August 2025), a regulatory compliance agent is an agent that a team creates to understand specific regulatory requirements. The guide names GDPR, SOX, and HIPAA. Such an agent continuously audits codebases for compliance issues, and it automatically implements the required controls and documentation.

The job as Anthropic describes it therefore covers both finding issues and acting on them. The guide lists this category among five examples of specialized agents that can be built on agentic coding platforms like the Claude Code SDK.